**How to fill in `_meta` on an MCP request under SEP-2575**

These steps follow SEP-2575 ("Make MCP Stateless", created 2025-06-18), a Final Model Context Protocol proposal kept as a historical record. Check the current MCP specification for authoritative requirements. Under this design there is no initialization handshake, and the details it used to carry travel in each request's `_meta` object, typed as `RequestMetaObject`.

1. Set `io.modelcontextprotocol/protocolVersion` to the MCP protocol version string used for the request. It is required.
2. Set `io.modelcontextprotocol/clientInfo` to identify your client software. It is required and uses the `Implementation` schema, in which `name` and `version` are mandatory and all other fields are optional.
3. Set `io.modelcontextprotocol/clientCapabilities` to a `ClientCapabilities` object. It is required even when you have nothing to declare. An empty object tells the server that the client supports no optional capabilities, and the server MUST NOT fill the gap by inferring capabilities from earlier requests.
4. Decide whether you want logs. Add the optional `io.modelcontextprotocol/logLevel`, a `LoggingLevel` value, to opt in for this request. This field replaces the `logging/setLevel` RPC. When you leave it out, the server MUST NOT send log notifications for the request.
5. Add `progressToken` if you use it. It remains an optional member of the object.

A minimal `_meta` in TypeScript, with no optional capabilities and no logging:

```ts
const _meta: RequestMetaObject = {
  "io.modelcontextprotocol/protocolVersion": "2025-06-18",
  "io.modelcontextprotocol/clientInfo": {
    name: "notes-client",
    version: "1.0.0",
  },
  "io.modelcontextprotocol/clientCapabilities": {},
};
```

Attach the object to every request, not only the first one.